**Getting the support tools onto a new machine**

Devon, an IT administrator at a furniture retailer, has been asked to set up Claude's help-desk tooling for the service team. He has a terminal open and wants to know what to type, and in what order.

Anthropic's Customer Support plugin is installed with two commands:

```
claude plugin marketplace add anthropics/knowledge-work-plugins
claude plugin install customer-support@knowledge-work-plugins
```

The first line adds the marketplace, which is Anthropic's `anthropics/knowledge-work-plugins` GitHub repository. The second line installs the plugin named `customer-support` from that marketplace. Devon runs them in that order, since the install command refers to `knowledge-work-plugins` after the `@` sign. The plugin he ends up with provides ticket triage, customer research, response drafting, escalation management and knowledge base authoring, and it is built primarily for Cowork while also working in Claude Code.